An owner with no Canva connection still gets finished work on an ad's visual: a creative brief that the owner or their designer can take and use, treated as the full deliverable. An owner who does have Canva connected gets the generated asset instead. Both paths are laid out for Claude in the ad-manager skill, which ships in Anthropic's Small Business plugin.